`baseline` is the variant name that the `PLAN.md` template in Anthropic's single-agent-loop-kit gives to the baseline, the score of the system as it is today. The template records five things for it: tasks complete, latency per task, tokens per task, model calls per task, and how far the score moved between reps (repeated runs). The entry closes the Evals section, and measuring it is part of the status box for the end of step 1.